**I have a chat ID. What request gets the conversation itself?**

*Terse version: want messages, uploads, and whatever documents Claude wrote in the chat.*

Call Get chat messages in the Compliance API (Claude Enterprise only), with the ID in the path:

```bash
curl --fail-with-body -sS \
  "https://api.anthropic.com/v1/compliance/apps/chats/claude_chat_01H5CWunD7RpVJ5bHa8RCkja/messages" \
  -H "x-api-key: $ANTHROPIC_COMPLIANCE_ACCESS_KEY" \
  -H "anthropic-version: 2026-10-21"
```

The response gives you the chat's messages, its attached files and its inline artifacts, meaning the structured documents Claude generates inside a chat. This is the second half of a two-step export. The first half is List chats (`GET /v1/compliance/apps/chats`), which you page through to collect chat metadata and IDs. Repeat the messages request once for each chat ID that the list returns.